# Specification: turning Safety Cases into tickets

**Purpose.** Anthropic gives a team 7 calendar days to respond to a Safety Case. This service checks the Safety Cases API (beta, part of the Compliance API) on a schedule and keeps one ticket per case.

**Intake.** The initial run lists cases without `updated_at[gte]`. Subsequent runs set it to the largest `updated_at` seen. Tickets are keyed on the case `id`, because the API returns cases slightly older than the requested time and returns a case again when it closes or gets a Safety Notice.

**Ticket contents.** From each `compliance_review_case` object, copy `id` (for example `rvc_01Hq3Zt8KpWv5NcR2yLbXs7D`), `organization_id`, `workspace_id`, `status`, `created_at`, `updated_at`, `policy_categories` (such as `["cyber"]`) and `enforcement_action`, which may be `null`. Also copy every `transcripts` entry's `item_id` and `user_profile_id`. A refresh button calls `GET /v1/compliance/review/cases/{case_id}`.

**Closing.** When `status.type` is `closed`, label the ticket from `status.reason.type`:

| Value | Label |
| --- | --- |
| `responded` | Anthropic has our response |
| `window_ended` | No valid response reached Anthropic within 7 calendar days of `created_at` |
| `ended_by_anthropic` | Anthropic ended the case before that |

**Notices.** A Safety Notice is a message from Anthropic about cases or the organization. Its `kind.type` sets the task:

* `response_requested`: respond to the Safety Case.
* `question`: contact the Anthropic account team.
* `warning`: show it as a warning.

**Unknown values.** Anthropic can introduce fields, `policy_categories` values, `enforcement_action` types, close reasons and notice kinds. The service accepts them and displays the raw value. For a parsed JSON response:

```python
LABELS = {
    "responded": "Response received",
    "window_ended": "Window ended",
    "ended_by_anthropic": "Ended by Anthropic",
}

def close_label(case: dict) -> str:
    reason = case["status"]["reason"]["type"]
    return LABELS.get(reason, reason)
```

This function assumes a closed case from the API, which always has a `status.reason`.